A property management firm uses Claude Opus 5.6 in two internal tools. One reviews lease clauses, and staff find an occasional review too brief. The other is a coding agent, which begins running tools before anyone has seen what it intends to do. Both are working-style differences from Claude Opus 5.5, and prompts can adjust them.

Claude Opus 5.6 writes more concisely than Claude Opus 5.5, and in rare cases it is too terse for detailed work such as legal review. The lease tool's prompt should ask for full detail.

In agentic coding, Claude Opus 5.6 might start calling tools before it states its plan. Since these users need the plan first, the agent's prompt should ask for progress updates.

The firm should apply both prompts in new conversations, which avoids editing earlier turns, something that can cause a 400 error by default on Claude Opus 5.6.